**Worked example: finding the newest vault on Google Cloud (Anthropic managed)**

A developer who uses Claude on Google Cloud (Anthropic managed) wants the ID and name of the newest vault. The tool for this is List Vaults, a beta endpoint invoked as `GET /v1/vaults` that returns pages of `BetaManagedAgentsVault` objects.

On this platform the `/v1/vaults` path is appended to a longer URL on `claude.googleapis.com` that holds the project, the location `global`, the workspace ID and the segment `invoke`. An access token printed by `gcloud` serves as the bearer credential:

```bash
curl https://claude.googleapis.com/v1/projects/$ANTHROPIC_GOOGLE_CLOUD_PROJECT/locations/global/workspaces/$ANTHROPIC_GOOGLE_CLOUD_WORKSPACE_ID/invoke/v1/vaults \
    -H 'anthropic-version: 2026-10-21' \
    -H 'anthropic-beta: managed-agents-2026-04-01' \
    -H "Authorization: Bearer $(gcloud auth application-default print-access-token)"
```

The version and beta headers need no platform-specific values. `2026-10-21` and `managed-agents-2026-04-01` are the same ones that the example requests for the Claude API and for Claude Platform on AWS send.

Since List Vaults orders its `data` array newest first, the answer is the first element of the first page. Suppose it matches the example vault:

```json
{
  "id": "vlt_011CZkZDLs7fYzm1hXNPeRjv",
  "archived_at": null,
  "created_at": "2026-03-15T10:00:00Z",
  "display_name": "Example vault",
  "metadata": {
    "environment": "production"
  },
  "type": "vault",
  "updated_at": "2026-03-15T10:00:00Z"
}
```

The developer reads the `vlt_`-prefixed ID from `id` and the name "Example vault" from `display_name`. The remaining fields give the `type` of `"vault"`, the `metadata` entry marking the environment as production, the `created_at` and `updated_at` timestamps, and a null `archived_at`.